**Worked example: measuring a protocol analysis pilot**

Consider a hypothetical clinical team that follows Anthropic's enterprise AI transformation guide for life sciences and pilots clinical trial protocol analysis with Claude.

**The starting problem.** The guide says that reviewing a trial protocol against regulatory guidance, eligibility criteria and endpoint definitions can take weeks and involve several specialist reviewers.

**The pilot workflow.** As the guide describes it, Claude ingests the full protocol, cross-references it against guidance, and flags inconsistencies. It then produces a structured summary that cites the relevant protocol sections, and reviewers validate it. The guide regards this as a low-risk way to move faster because a human validates every finding.

**The measures.** The team fits the guide's metric categories to this workflow.

- For adoption, which concerns how many people use the tool and how often, the team counts daily active users, feature use, and session frequency across teams.
- For efficiency, it documents time saved and productivity gains by comparing review time before and during the pilot. The guide illustrates this category with report preparation cut from weeks to hours.
- For quality, it can choose among the guide's measures: accuracy in data extraction, error rates, and first-pass approval rates.
- For scientific and regulatory impact, it selects relevant outcomes from the guide's examples, which are faster discovery timelines, improved trial recruitment and retention, earlier safety-signal detection, and higher-quality submissions.
- For satisfaction, it surveys reviewers on their experience through Net Promoter Scores, task difficulty ratings, and willingness to recommend the tool.